**I remember typing `claude import` once and landing in a normal chat session. A colleague gets an error message. Which of us is remembering wrong?**

Both can be right, depending on the Claude Code version. Before v2.1.222, a build with the import flow turned off treated the word `import` as a prompt and started an interactive session, which matches what you recall.

From v2.1.222, when Claude Code finds the import flow off, it exits with code 1 and prints this instead:

```text
`claude import` is not yet available in this build. Run `claude` and use /mcp or edit ~/.claude/settings.json directly.
```

The message means the feature flag for `claude import`, which Claude Code fetches from Anthropic and caches on disk, has a cached value of off.